**Q: Can I concatenate two roots into one file and hand that to our Claude Enterprise MCP tunnel? It comes to roughly 10 kB.**

That file breaks two rules. If you bring your own certificate authority (CA) to an MCP tunnel in Claude Enterprise, the CA file has to hold a single certificate, not several joined together, and its size can't exceed 8 kB. The encoding must be PEM. Reduce the file to the one certificate that you intend to use, which has to be a private, self-signed root dedicated to the tunnel. A clean upload afterward still doesn't prove that the CA meets the other requirements.